**Will my hand-written Anthropic profile break without a `version` field?**

*I wrote `configs/production.json` myself and left `version` out. I figured the SDK would reject it.*

It won't be rejected for that. When a config you authored by hand has no `version`, the Anthropic SDK treats the file as the current version.

The field belongs to both files that make up a profile's storage: the config file at `<config_dir>/configs/<profile>.json` and the credentials file at `<config_dir>/credentials/<profile>.json`. The SDK writes it automatically. Should you add it yourself, put it at the top level as a string in `major.minor` format, so `"version": "1.0"` with quotes around the value.